Reviewing a proxy allowlist, a security analyst finds a wildcard domain she doesn't recognize next to the Microsoft sign-in and Graph hosts added for Claude. She wants to delete it or replace it with one fixed hostname.

The entry, `*.svc.ms`, serves the local Microsoft 365 connector in Claude Desktop on 3P, which calls Microsoft directly from each device. To get a PDF version of an Office document, such as a Word or PowerPoint file, the connector follows a Microsoft Graph redirect to a host that Microsoft chooses. On a commercial tenant, that host is under `*.svc.ms`.

She should keep the wildcard whichever cloud her tenant uses. Allow `*.svc.ms` on every cloud, because Microsoft lists it with the SharePoint and OneDrive endpoints for commercial and GCC, GCC High, and DoD tenants.